Say your team relies on a Claude assistant, while people outside the business use a free service that you built on Claude. The first counts as internal use and the second as customer use. Before linking in Anthropic's Verification Portal, make sure the two don't share an AWS account, Google Cloud project, or Azure subscription. A company with both uses needs separate accounts.